Dashboard records need a place to be stored, and that place is a database attached to the artifact when it is first published. The creating publish therefore carries `capabilities: {db: {}}`, while each update leaves the `capabilities` field out so the page retains its existing setting. The declaration serves storage only; reading the records is the skill's job, not the page's. These are the capability rules for live dashboards in the Claude for Manufacturing plugin.